# Design Note: Why a Meal Planning Prompt for Claude Carries Guidelines

**Principle.** Specificity is among the most effective ways to get better results from Claude. A prompt that leaves everything to the model's interpretation gives up control of the output, whereas clear guidelines or steps direct Claude toward what the author is looking for.

**Evidence.** The course Claude with Google Cloud's Vertex AI tested this on a meal planning prompt. Before guidelines were added, the prompt earned an evaluation score of 3.92. Afterward it earned 7.86, more than twice the original figure.

**Layout of the improved prompt.** It opens with the task: "Generate a one-day meal plan for an athlete that meets their dietary restrictions." The athlete's details follow as interpolated values:

```
- Height: {prompt_inputs["height"]}
- Weight: {prompt_inputs["weight"]}
- Goal: {prompt_inputs["goal"]}
- Dietary restrictions: {prompt_inputs["restrictions"]}
```

The final block is a numbered list under the heading `Guidelines:`.

**What the six guidelines require.** The plan must include an accurate daily calorie amount and show the amounts of protein, fat and carbs. It must specify when to eat each meal and use only foods that fit the restrictions. Every portion size must be listed in grams, and the plan must stay budget-friendly if that is mentioned.

**Intent.** The list is not an attempt to micromanage Claude. It establishes the conditions for success, since Claude works better when its instructions are clear about the desired result and about how to reach it.